An uncertain count of suspect parts must not shrink or harden as a nonconformance report (NCR) moves downstream. A scope on a record with `traceability_complete` set to false stays widened, keeps its reasoning attached, and is never narrowed again. A quantity flagged by `qty_suspect_is_minimum` set to true is written as "at least N" in each place it shows up, and that covers the 8D and the customer pack. Both are degraded behaviors, not blocks, of the `root-cause-capa` skill, set by the claude-for-manufacturing plugin's NCR contract in the anthropics/claude-plugins-official repository.